Server first, switch second: that order matters when a Claude Enterprise organization starts inspecting uploads with Inference hooks. The protocol has an AI security server allow any frame type that it doesn't recognize, so one with no rules for file frames (verdict requests about files) normally lets all files through, whatever **Failure handling** says. Write the file-frame rules, make sure that prompts get verdicts too, and try the rules out. Only then enable the beta **Check files** switch and confirm, adjusting **Largest file size (MB)** or **File verdict timeout (ms)** with **Save changes** if necessary.